`certificate signed by unknown authority` in the tunnel client's log, for an MCP tunnel in Claude Enterprise, is fixed through the forward proxy setup. Follow the MCP tunnel forward proxy instructions starting at "Choose what the forward proxy inspects". When you reach **Continue the deployment**, use the case for a running stack. The setup component can log the same text, and there the case for a failed setup applies instead. A research preview tunnel can follow this only on release 3.0.0 or later.